One C# service class in a hotel booking product makes two kinds of Claude API calls. Short room descriptions go through the regular `client.Messages` endpoint, and the concierge chat goes through `client.Beta.Messages`. To keep the compiler quiet, the developer has been spelling out full namespaces on nearly every line.

An alias is shorter. In the Anthropic C# SDK (13.1.0), `Anthropic.Models.Messages` and `Anthropic.Models.Beta.Messages` share unprefixed names such as `MessageCreateParams`, so importing both plainly causes error CS0104. Import the Beta namespace normally and give the non-beta one an alias:

```csharp
using Anthropic.Models.Beta.Messages;
using NonBeta = Anthropic.Models.Messages;
```

From then on, `MessageCreateParams` is the beta type for the concierge chat, and `NonBeta.MessageCreateParams` is the non-beta type for the room descriptions. The alias is needed only when a file uses non-beta types too.